**Create setup token**, under **Setup tokens** in claude.ai, issues a short-lived credential for a Claude Enterprise MCP tunnel. The Owner gives it a name and copies it immediately, because it's shown once. Expiry comes after 1 day unless the Owner selects 7 days under **Expires in**. Whoever holds the token can add or revoke a certificate authority (CA) on the tunnel. The step is skipped when the engineer uses their own certificates.